As the new fiscal year approached, a finance planner dreaded the annual request to help rank every customer so that reps knew whom to call first. That exercise is account propensity scoring, and Travis Bryant, Head of US Mid-Market GTM at Anthropic, calls it the biggest project he has run through Claude Cowork. It covered Anthropic's whole mid-market segment. Every fiscal year, each account in the book needs a score that helps the assigned account executive (AE) prioritize the territory. Bryant says that in his previous companies and roles, work like this ran for hundreds of hours across RevOps (revenue operations), FP&A (financial planning and analysis) and marketing. With Claude Cowork, he says, "I did it in one night." He defined scoring rubrics with Claude, then had Claude Cowork score the 4,000-account list overnight.